Claude centralized management, the beta on Enterprise plans that gives a parent organization a console at admin.claude.com, is closed to two kinds of parent organization. A parent with a HIPAA-enabled child organization can't enroll. A parent whose only child organizations are Team plans can't enroll either. A child organization is an individual Claude organization under the company's parent.